On the Claude API, multilingual support (Claude's handling of input and output in many languages) can be reached through two APIs: the Messages API and Managed Agents. The same pair is available on Claude Platform on AWS and on Claude Models on Google Cloud (Anthropic managed). Across these three platforms, both APIs have the status "Available," and both cover all Claude models.